**Making Claude Opus 5.5 the language model of a LlamaIndex RAG pipeline**

To have Claude Opus 5.5 act as the LLM in a LlamaIndex retrieval-augmented generation (RAG) pipeline written in Python, you create an LLM object with the model identifier `claude-opus-5-5`. The Claude Cookbook notebook "RAG pipeline with LlamaIndex", published March 1, 2024, does this in two lines:

```python
from llama_index.llms.anthropic import Anthropic
llm = Anthropic(model="claude-opus-5-5")
```

The import path begins with `llama_index`, so the class at work here is LlamaIndex's own `Anthropic` LLM class from the `llama_index.llms.anthropic` module.